**Timeline: a video engagement in an app built on the Zoom Contact Center iOS SDK**

This sequence arranges the guidance of the partner-built Zoom plugin (in Anthropic's knowledge-work-plugins repository) around the moments an iOS app passes through.

**Context setup.** A `ZoomCCContext` is created and given a user name and a cache folder, with share settings added optionally. The app sets it on `ZoomCCInterface.sharedInstance()`.

**App state changes.** iOS reports these to the app delegate, and the app forwards four of the callbacks to the SDK, a practice called lifecycle bridging. When the app becomes active, `applicationDidBecomeActive` is forwarded to `appDidBecomeActive`. When it is about to resign active status, `applicationWillResignActive` goes to `appWillResignActive`. On entering the background, `applicationDidEnterBackground` goes to `appDidEnterBackgroud`, which is how the plugin spells that name. Before termination, `applicationWillTerminate` goes to `appWillTerminate`.

**Rejoining.** The rejoin flow depends on earlier configuration of the app URL scheme and the admin rejoin URL. When the `open url` callback arrives, the app forwards it to a rejoin handler, calls the video service rejoin API with a prepared `ZoomCCItem` (the item object also built during service initialization), and pushes the returned view controller in the completion block.

**Ending.** The video engagement is closed with `endVideo`. The corresponding methods for other services are `endChat` and `endScheduledCallback`. Service `logout` or uninitialize patterns are used when the flow design calls for them.